Say your self-hosted worker registers a function called `get_invoice_status`. For a Claude Managed Agents (beta) agent to call it, the agent needs a declaration carrying that same name, a description of what it does and an object schema for its input:

```json
{
  "type": "custom",
  "name": "get_invoice_status",
  "description": "Check whether an invoice has been paid, by invoice ID.",
  "input_schema": {
    "type": "object",
    "properties": {
      "invoice_id": { "type": "string", "description": "The invoice ID" }
    },
    "required": ["invoice_id"]
  }
}
```

The schema lists fields under `properties` and mandatory ones under `required`. This JSON is a `custom` entry, and it belongs in the agent's `tools`.